Claude for Small Business is switched on from inside Claude Cowork. Setup has three steps. First, the user toggles the package on. Second, the user connects their tools, such as Intuit QuickBooks or PayPal. Third, the user picks the job to be done from the ready-to-run workflows that the package provides.